A cloud engineer whose company already runs on Amazon's cloud is asked how long it might take to get a Claude prototype running. Inscribe's experience, reported in Anthropic's case study, offers one data point. Inscribe integrated Claude with its existing Amazon Web Services (AWS) infrastructure. CTO Conor Burke said, "We started testing and deploying Claude in Amazon Bedrock within a day," and explained that this allowed the company to iterate on and refine its AI Risk Agents quickly. Those agents automate fraud detection, document verification, and risk analysis for banks and fintechs. The case study also lists implementing new AI models in one day among Inscribe's results with Claude.